**Q: When did the MCP Infrastructure WG charter first appear, and who was named to lead it?**

The changelog of the Model Context Protocol (MCP) Infrastructure Working Group charter recorded the initial draft on 2026-09-22. That draft named three Leads: David Soria Parra, Sambhav Kothari, and Den Delimarsky.

The charter lists David Soria Parra (DSP) and Den Delimarsky with Anthropic and Sambhav Kothari with Bloomberg, each with the term "Initial." On GitHub, David Soria Parra is @dsp and @dsp-ant, Den Delimarsky is @localden, and Sambhav Kothari is @sambhav. The Leads decide the group's priorities and its meeting logistics and scheduling autonomously.